A freelance web developer uses Claude Code on several client sites. She has a short list of things she never wants done in her projects, and she would like them checked automatically instead of typing them out again in every session.

Hookify answers this. It is a plugin in the `plugins` folder of Anthropic's claude-plugins-official repository, the folder for internal plugins that Anthropic develops and maintains. Hookify creates custom hooks, which are checks that watch for a pattern and show a message when it matches, in order to prevent unwanted behaviors. It can build them in two ways: from explicit instructions that she writes, or by analyzing conversation patterns. For the first way she types the instruction after the command:

```
/hookify Don't use console.log in TypeScript files
```

For the second way she runs `/hookify` with nothing after it.